**My scheduled agent run never started. How would I have known?**

A scheduled run in Claude Managed Agents produced no session last night, and I only noticed this morning. Separately, I worry about the OAuth credentials for our MCP servers going stale unnoticed. Are there alerts for these?

**Answer:** Yes, Claude Managed Agents (beta) covers both with webhooks.

For scheduled runs that fail to start a session, subscribe to `deployment_run.failed` and `deployment.paused`. Those are the two to watch for the situation you ran into last night.

For MCP OAuth credentials that cannot refresh, subscribe to `vault_credential.refresh_failed`.

Add these next to your `session.*` subscriptions, and verify the signature on each delivery as you do for the others.